The Claude Enterprise security center, a page in Organization settings that compares settings with Anthropic's recommended configuration, checks the organization's configuration each time the page loads. As a result, the controls it checks automatically reflect the organization's current settings. Organizations that have the Compliance API can read the same results through that API. Anthropic announced the security center in beta on November 5, 2026.